**Q: Does everyone on our Claude Desktop third-party (3P) rollout have to install the Claude browser extension by hand? Half of them use Edge, too.**

A: Hand installation is one of two routes. Users can install Claude in Chrome, Anthropic's browser extension, from the Chrome Web Store in either Google Chrome or Microsoft Edge, on macOS or Windows, so your Edge users are covered. Alternatively, as the admin you can deploy the extension to them with Chrome's management policies.

Whichever route you take, each user signs in to the extension with the work account they use in Claude Desktop. On 3P, Claude in Chrome is available only to organizations managed from the Enterprise Admin Console.